**Why the scripted setup is more open than the hand-made one**

While prototyping a recipe-formatting agent, a developer set up its sandbox by clicking through a web form, and the agent could not reach outside sites. She then recreated the setup in code, skipped the network settings, and found the agent reaching outside hosts.

The two routes start from different defaults in Claude Managed Agents (beta). The Claude Console form for creating an environment opens with **Limited** selected and nothing else allowed. An API create request that leaves out `networking` gets `unrestricted`, meaning full outbound access except for a general safety blocklist.

API requests should therefore state `networking` explicitly. This Python call selects `limited` with no hosts allowed:

```python
environment = client.beta.environments.create(
    name="recipe-formatter",
    config={
        "type": "cloud",
        "networking": {"type": "limited"},
    },
)
```